**Q: New here. My billing info changed since I subscribed to Claude Pro on the web. How do I fix it, and when does the change kick in?**

You edit it through the payment method in your Claude settings. For a Pro, Max, or Ultra subscription purchased on the web:

1. Click your initials or name in the lower left corner and select "Settings".
2. Open Settings > Billing.
3. Click "Update" beside your payment method.
4. Fill in the new billing details in the payment update form.
5. Click "Update" to save.

The updated payment method is charged the next time your subscription renews. Subscriptions bought through Claude for iOS or Claude for Android are different: the payment method is managed in the Apple App Store or Google Play account.